**Is tracking a workflow run something only the server operator can do from a shell, or can my app do it?**

Your app can. In Claude Managed Agents, a workflow run is the background execution of a script that an agent wrote to start many agents and combine their results, part of the dynamic workflows beta. A run has states and events, and a client can follow them.

Operators of a self-hosted server have a separate tool. The `cma-server sched` command with `runs` lists the open runs with their session IDs and run IDs, and `end-run <session-id> <run-id>` in place of `runs` ends one. A run ended that way can't be resumed, and the session's agent can still start another.